First-time users of Claude for Microsoft 365, an early access Office add-in in Claude for Government, don't reach the chat box right away: a short welcome and a notice that they must acknowledge come first. For any sign-in, the path into Claude runs from **Approve** in the browser back to the pane in Office, where a **Continue** button opens Claude and the confirmation reads **You're signed in**.